"See the attached spreadsheet," reads a message in Lindiwe's imported chat, but no spreadsheet is there. The financial analyst signed in to claude.ai to copy her history into Claude Desktop on third-party (3P), and she plans to retry with a downloaded export in the hope of getting the file.

The retry won't help. A member's own claude.ai export never includes the contents of files attached to a conversation or uploaded to a project's knowledge. This is a security policy on claude.ai, and it covers both import paths, **Sign in to claude.ai** and **Choose a downloaded file**. An imported chat keeps the message that mentioned an attachment and lacks the file itself.

For project material that she still has, Lindiwe can use the **Files** row on the project's page, available in Claude Desktop 20.3155.0 or later, to add files to the project.